`Authenticate` is the option in Claude Code's `/mcp` panel that completes OAuth sign-in for a Model Context Protocol (MCP) server you've already added. Start a Claude Code session and open the panel:

```text
/mcp
```

Select the server from the list, for example `sentry`, press Enter, and choose `Authenticate`. Your browser opens to the service's sign-in page, where you approve the connection. Back in Claude Code, the server's status changes to connected.